Two partners in a specialty coffee wholesaler are deciding whether to link their customer lists and sales records to an AI service. One of them asks what happens to that information afterward and who owns the results.

Anthropic's Claude for small business page makes three statements on this point. First, by default Anthropic doesn't train on a customer's business data on Team and Enterprise plans. The statement is a default, and it names those two plans. Second, customers own their inputs, outputs and data. Third, Anthropic says, "We don't sell your data or use what's in your tools to build products that compete with you."

Since the wholesaler has more than one person, the plan that Anthropic suggests for it is Team, which is one of the two plans named in the no-training default.